**Q: I'm new to the Claude Tag beta API. How do I see which of our Slack channels Claude has been set up in?**

Call List Slack Channels, `GET /v1/organizations/claude_tag/slack_channels`. It covers one Slack workspace per request and returns that workspace's set-up channels, ordered by `created_at` with the newest first. A channel can become set up in claude.ai, through Claude's first use in it, or through an API request. Channels that are not set up do not appear, because Slack is what holds the full list of a workspace's channels. If your organization owns the workspace only through a Slack Enterprise Grid, the request returns 404 until that workspace is set up.